**Tiers and slider in Claude's gift pyramid**

Each tier of the gift pyramid that Claude draws in the Claude app for a fundraising campaign shows three numbers. The first is the gift range, the second is the number of gifts the campaign needs at that level, and the third is the number of qualified prospects that realistically takes. A slider sits above the pyramid. Dragging it changes the campaign goal, and every tier rebuilds while the user watches.